A security engineer at an airline has spent a quarter trying automated code review and faster patching. Some of it went well, some stalled, and he would like to tell the people whose advice he followed and explain where his team is still stuck.

Anthropic asked for this kind of feedback at the end of "Seven security projects for defenders to start now," the December 18, 2026 article by Cybersecurity Lead Michael Moore in the series Giving defenders the advantage. The company invited defenders to share what they have tried in their organization, what has and hasn't worked, and where they still need support. It gave two ways to get in touch: reach out to the organization's account team, or write to cyber-defenders@anthropic.com. The engineer can use either route and cover those three topics in his message.